Before downloading anything from a Managed Agents session, an application needs the IDs of that session's files. The Claude PHP SDK provides them through a file listing scoped to the session: pass the session's ID as `scopeID` and include `managed-agents-2026-04-01` in `betas`. The method that accepts these arguments is `$client->beta->files->list()`, which is a beta call.

```php
$files = $client->beta->files->list(
    scopeID: $session->id,
    betas: ['managed-agents-2026-04-01'],
);
echo $files->data[0]->id . "\n";
```